The manager of a university teaching lab wanted the Claude Science desktop app to stop looking for new versions on its own in the middle of term. The setting for that goes in each member's config.toml:

```toml
[update]
auto_update = false
```

This turns off the background check for updates. On a Mac where Claude Science opens in its own window instead of a browser tab, the key requires version 0.1.69 or later.

It doesn't freeze the version. A member can still check for and install an update from inside Claude Science. Such an update can switch a Mac copy from the browser tab to its own window, so the key doesn't prevent that switch either.

The standalone app has closed: access ended December 16, 2026 (January 8, 2027 for Enterprise), and Claude Science is now in Claude.